**Q: Migrating from Claude Opus 4.5 to Opus 4.6. Our requests end with an `assistant` message containing an opening brace. Safe to keep?**

No, remove it. Ending the conversation with an `assistant` message is called prefill, and Claude Opus 4.6 rejects it. The same holds for all Claude 4.6 and later models and for Claude Mythos Preview.

Your current setup has a side effect worth knowing too. Models outside that group, such as Claude Opus 4.5 and Claude Haiku 4.5, accept a prefilled request, but the Claude API serves it with thinking off. Any of your Opus 4.5 calls that asked for thinking and also prefilled the brace ran without thinking. If the brace was there to get JSON, `output_config.format` works with thinking and leaves only the JSON in the text block.